**An `@claude` comment gives PR Steward instructions for one pull request**

An `@claude` comment tells PR Steward what you want on a single GitHub pull request that you opened. PR Steward is the Claude Code agent that pushes commits for review feedback and attempts to fix failing checks and merge conflicts in repositories where it's on. Start the comment with `@claude`, then write your request. This comment limits PR Steward to one kind of failure:

```text
@claude only fix the lint failures. I'm still working on the tests.
```